**Models API: reading async tool support**

The Models API on the Claude API reports, per model, whether async tools are supported. Async tools launched on the Messages API on December 9, 2026, and let an application answer a slow tool call with a `tool_result` whose `status` is `"running"`, then send the result later. The value to read for a model is:

```
capabilities.async_tools.supported
```

Getting the types for async tools required updating to the latest version of the SDK.